The first prototype that Claude Cowork built for Amara, a design lead at an education company, worked, but its structure and tone differed from the ones her team likes. She also had a dozen screens to review and no idea where the weak spots were.

Two small changes improve the next draft. First, she drops an example she likes into the working folder, the folder on her machine that Cowork reads from, and Cowork matches its structure and voice. Second, she adds one phrase to her prompt:

```
flag anything you're not confident about
```

With that instruction, Cowork is asked to mark its uncertain choices, so Amara knows where to look first when she reviews the draft.